# Choosing a Synchronization Pattern for a Collaborative Zoom App

A collaborative Zoom App is one in which multiple meeting participants interact with the same shared state simultaneously; whiteboards, polls, text editors and dashboards are typical cases. The Collaborative Apps guide in the Zoom plugin, part of the partner-built folder of Anthropic's knowledge-work-plugins repository, offers three ways to keep that state in sync. Which one fits depends on the kind of state the app shares.

**If the state is simple, such as a counter or a toggle,** the guide's match is SDK messaging. It relies on the Zoom Apps SDK's connect() and postMessage() calls, and state sync requires no server. The guide labels it the simplest pattern.

**If the app is a poll, a game or a dashboard,** the match is server relay. The transport is Socket.io or WebSocket, and the app's own backend acts as the source of truth.

**If participants edit text or drawings concurrently,** as in a text editor or a whiteboard, the match is CRDT sync, the conflict-free pattern. It is built from Y.js and WebRTC.

The three choices also form a ladder of complexity:

| Pattern | Technology | Best for | Complexity |
|---|---|---|---|
| SDK messaging | connect() + postMessage() | Simple state (counters, toggles) | Low |
| Server relay | Socket.io / WebSocket | Polls, games, dashboards | Medium |
| CRDT sync | Y.js + WebRTC | Text editors, whiteboards | High |